`BetaBrowserClickTarget` says where a browser action takes place in Anthropic's beta Messages API. It is one of two types. A `BetaBrowserRefTarget` names an element by reference. A `BetaBrowserCoordinateTarget` names a point with `type: "coordinate"`, `x` (pixels from the left edge of the viewport) and `y` (pixels from the top edge). Both numbers have a minimum of 0 and use the same frame as a full-viewport screenshot.

```json
{"type": "coordinate", "x": 240, "y": 130}
```

```json
{"type": "ref", "ref": "ref_7"}
```